Schools approve a lesson-planning app without trouble, and Anthropic's authorization server accepts the app's signed tokens. The developer assumes that the same setup also lets his server send requests to Claude, and he looks for the reason it hasn't been enough.

In Linked billing, the Claude Platform beta in which customers pay through their own Claude organization, two separate mechanisms are involved:

- **Client authentication** proves that a request to `auth.claude.com` comes from your app. The back end sends a client assertion, a short-lived JWT from your identity provider.
- **The federation rule** belongs to the operator service account, the non-human account that bills linked customers. The rule lets your back end call the Claude API as that account.

Finishing one doesn't complete the other. The developer still has to create the service account with its own federation rule, then select it as the app's operator in the Claude Console.